The `instrument-data-to-allotrope` skill, which converts raw lab instrument output to Allotrope Simple Model (ASM) JSON or flattened CSV, can be installed by an individual Claude.ai user. Download the skill's ZIP file, open skills in Claude and select Add. Choose the upload option, then select the ZIP. If skills or Add is missing, check that "Code execution" is on in Settings; on Team or Enterprise, contact your team admin.